No single procedure yields the first OAuth access and refresh tokens for every MCP server used with Claude Managed Agents (beta). Each server's own documentation describes how to get them, and that initial step is yours. Renewal afterward is Anthropic's job, done automatically via `refresh.token_endpoint`, once the tokens are saved in a vault as an `mcp_oauth` credential.